Malicious code running in a sandbox can send your data to any organization you have chosen to trust, which sets the bar: you must be comfortable with that organization having everything in your sandboxes. In exchange, its access tokens and API keys work there like those of the organization that runs the session. Claude Managed Agents (beta) offers this to eligible organizations whose sandbox code has to use another organization's credentials and can't be relocated. The mechanism is the trusted organizations list.